A procurement manager at a manufacturing company is filling out a vendor comparison sheet and reaches three rows: how long information is kept, who holds the encryption keys, and where the model does its processing. For Claude Enterprise, Anthropic lists a data control that matches each row. Custom data retention covers how long data is kept. Customer-managed encryption keys put the keys under the customer's management. US-only inference, where inference means running the model to produce a response, covers the location of processing. The manager can enter all three as data controls that Claude Enterprise includes. One footnote belongs on the sheet as well: Anthropic states that data retention controls are currently available on Claude Enterprise only.